# Questions and answers: wiring AI Query events and settings on Windows

These answers concern AI Query, Zoom AI Companion's question-and-answer feature, in the Zoom Meeting SDK for Windows. They follow the example in the partner-built Zoom plugin kept in anthropics/knowledge-work-plugins.

**How does an app receive AI Query events?**
It derives a class from `IMeetingAICompanionQueryHelperEvent`, creates an instance, and passes its address to the `IMeetingAICompanionQueryHelper` with `queryHelper->SetEvent(&queryHandler)`.

**Which overrides deal with request handling?**
There are four, which the example leaves empty:

```cpp
void onReceiveRequestToEnableQuery(
    IMeetingApproveEnableQueryHandler* pHandler) override {}
void onReceiveRequestToStartQuery(
    IMeetingApproveStartQueryHandler* pHandler) override {}
void onQueryEnableActionCallback(
    IMeetingEnableQueryActionHandler* pHandler) override {}
void onReceiveRequestToSendQuery(
    IMeetingApproveSendQueryHandler* pHandler) override {}
```

**How does the app learn that the query setting changed?**
The override `onQuerySettingChanged` receives a `MeetingAICompanionQuerySettingOptions` value. `MeetingAICompanionQuerySettingOptions_OnlyHost` restricts questions to the host. Under `MeetingAICompanionQuerySettingOptions_WhenParticipantsJoin`, participants can ask about what was discussed since they joined. Under `MeetingAICompanionQuerySettingOptions_WhenQueryStarted`, all can ask about what was discussed since the AI started. The example's switch statement leaves room for other settings beyond these three.

**Can any participant change that setting?**
No, the change is for the host only. Before calling `ChangeQuerySettings()`, which sets who can ask questions, the app calls `queryHelper->CanChangeQuerySetting(canChange)`. Two conditions must both hold afterward: the return value is `SDKERR_SUCCESS`, and `canChange` is true.

**How does the app read the current setting?**
It calls `GetSelectedQuerySetting()` on the query helper, which returns the current `MeetingAICompanionQuerySettingOptions` value.